Four lines of text and one empty line are all that a music licensing company's developer gets back from the log, with no field names to say which is which. She wants to label each part before writing a parser.

The response came from `GET /v1/compliance/transparency_log/checkpoint`, part of the Access Transparency transparency log (beta) in the Claude Platform Compliance API. It is `text/plain` in the C2SP signed-note format. The values here are illustrative:

```text
axt.anthropic.com/25f6429a-3293-49bf-afed-cb312911554b
1207
C6C4HzGRqDNlbu54LWCvpDX0NcB5DRTmLcjM4u5vWUI=

— axt.anthropic.com/25f6429a-3293-49bf-afed-cb312911554b q83vATBFAiEAvL8m…(base64)…
```

Line one is the origin, which names the organization's log. Line two is the tree size in decimal, and line three is the root hash in base64. Below the blank line, each key that signed the checkpoint has its own signature line, so there can be more than one. Such a line opens with an em dash (U+2014), gives the origin and finishes with a base64 value.